A field engineer launches Claude Code at a wind farm where the connection keeps dropping. One day it starts with a warning, and after several days offline it refuses to start.

Both outcomes follow the defaults for server-managed settings, the policy fetched from Anthropic's servers on Teams and Enterprise plans. If the fetch fails at startup, the CLI continues on unexpired cached settings, with some exceptions, and withheld values such as cached proxy and credential variables stay withheld until a fetch succeeds. Administrators should plan for the cache to expire 24 hours after the last successful fetch.

With expired or no cached settings, a developer on a saved Team or Enterprise claude.ai login usually can't start a session. A session that does start can run without server-managed settings, while still applying endpoint-managed settings from MDM or a managed settings file. The engineer should check that the machine reaches `api.anthropic.com`.